A Claude design system (beta on Pro, Max, Team, and Enterprise plans) opens as a list of sections beside the section being read, and it supports these keyboard shortcuts. Return on a section in the list moves into that section. Cmd+F6, or Ctrl+F6 on Windows, moves between the list and the section. Cmd+Z, or Ctrl+Z on Windows, undoes a change when you're not in a text box. Live component previews can't be reached with Tab, so they can't be operated from the keyboard, although each component's name and notes can be read.